Up to 10 URLs at once is how many pages Claude can read, summarize, or scrape through one of the core tools of a Claude marketplace plugin. The tool pulls clean, token-efficient content out of each page, JavaScript-rendered pages included. It is called fetch, and it belongs to TinyFish, the cloud browser and web agent plugin.